A tool handler written for the Go SDK's beta `BetaToolRunner` has to tell Claude whether its work happened. A refused or failed call is signaled by a non-nil error paired with an empty value. A completed call is signaled by text in a `BetaTextBlockParam` and a `nil` error.

```go
if err := sendEmail(input.To); err != nil { // application function
    return anthropic.BetaToolResultBlockParamContentUnion{}, err
}
return anthropic.BetaToolResultBlockParamContentUnion{
    OfText: &anthropic.BetaTextBlockParam{Text: "sent to " + input.To},
}, nil
```

Both paths use the type `anthropic.BetaToolResultBlockParamContentUnion`.